**Q: C#: where do the tools and the iteration cap go? Inside `MessageCreateParams`?**

They are separate arguments. In the Claude API's C# SDK, `client.Beta.Messages.ToolRunner` creates the beta tool runner, which runs Claude's tool calls and manages conversation state. The first argument is a `MessageCreateParams` holding the model, token limit, and messages. The tool list comes second, and `maxIterations`, which bounds the loop, follows as a named argument. You read each response with `await foreach`. In this example with Claude Opus 5.6, `getWeatherTool` is a tool you defined earlier:

```csharp
var runner = client.Beta.Messages.ToolRunner(
    new MessageCreateParams
    {
        Model = Model.ClaudeOpus5_6,
        MaxTokens = 1024,
        Messages = [new BetaUserMessageParam { Content = "What's the weather in Denver?" }],
    },
    [getWeatherTool],
    maxIterations: 10
);

await foreach (var message in runner)
{
    // Each response message arrives here.
}
```